**Summaries are attached to the wrong articles**

*I ran a Claude message batch from PHP, used a counter in my results loop to index into my original `$articles` array, and several summaries landed on the wrong rows. What happened?*

The counter is the bug. Results from `resultsStream()` in the Claude PHP SDK arrive in any order, so the third result needn't belong to the third request. Match on `$entry->customID`, the ID you set on each request at creation. With your articles keyed by those same IDs:

```php
foreach ($client->messages->batches->resultsStream($batch->id) as $entry) {
    if ($entry->result->type === 'succeeded') {
        $articles[$entry->customID]['response'] = $entry->result->message;
    }
}
```

On a result the property is named `customID`. On the request side, write the key as `customID` or `custom_id`, since `customId` sends no `custom_id`.